A screenwriting tool keeps character notes for each script, and months of rewrites have left them inconsistent. Its developer wants Claude to reconcile the notes with old conversations, and his config file names only Opus and Fable models. He needs to know which versions qualify.

Dreams in Claude Managed Agents (research preview on the Claude API) do this job, rebuilding a memory store from past sessions. The supported Opus models are Claude Opus 5.6, 5.5, 5, 4.8 and 4.7. The supported Fable models are Claude Fable 5.2, 5.1 and 5. The choice goes in `model`, shown here in Python:

```python
dream = client.beta.dreams.create(
    inputs=[
        {"type": "memory_store", "memory_store_id": store_id},
        {"type": "sessions", "session_ids": [session_a, session_b]},
    ],
    model="claude-fable-5-2",
)
```

Passing `claude-opus-4-7` or `claude-opus-5-6` works the same way.